**What is the Snyk Security plugin I keep seeing in the Claude marketplace?**

Snyk Security is a plugin listed in the Claude marketplace. Its listing describes it in one line: "Easily find and fix security issues in your applications leveraging Snyk platform capabilities." In other words, the plugin draws on the Snyk platform to help you locate security problems in an application and then fix them. The listing says the scanning reaches code, dependencies, infrastructure and containers, and the marketplace page offers an "Add to Claude" link for the plugin.